The editor of a trade magazine complains to her developer, Hamid, that the automated draft review skims over things. One request asks Claude to judge structure, tone, headline strength and jargon together, and each gets a sentence or two.

Hamid can restructure the review as a parallelization workflow: split the task into specialized sub-tasks, run them at the same time, and aggregate the results in a final request. One benefit of this pattern is focused attention. Claude can concentrate on one specific analysis at a time instead of juggling multiple complex considerations. The request about tone deals only with tone, and the request about headlines deals only with headlines. The last request then gathers the four reviews into one report for the editor.